**Q: How do I see everywhere a Claude Tag Bundle is attached? And will the list be complete?**

Call List Bundle Targets in the beta Claude Tag API:

```
GET /v1/organizations/claude_tag/bundles/{bundle_id}/targets
```

A Bundle Target is a Bundle's attachment to a Slack channel or a Slack workspace. The endpoint lists the channels and workspaces that the Bundle is attached to, ordered by `created_at` with the newest first.

The list covers only channels and workspaces that your organization owns. If the Bundle is attached to anything else, no Bundle Target exists for that attachment, so it won't show up in the response.